A bookkeeper for a cleaning company wants a list of customers who owe money, with amounts and days late that are easy to read down the page. In the artifact style guide of Anthropic's Small Business plugin, tables use hairline row dividers and no heavy grid. Numbers are right-aligned in `--font-mono`, the monospace font, and the guide's example marks those cells with `class="num"`. The table is wrapped in `.table-scroll` to handle width.

```html
<div class="table-scroll">
  <table>
    <thead><tr><th>Customer</th><th>Amount</th><th>Days overdue</th></tr></thead>
    <tbody>
      <tr><td>Corwin & Bay</td><td class="num">USD 1,240</td><td class="num">14</td></tr>
    </tbody>
  </table>
</div>
```

Both the amount and the count of days are numbers in a column, so both cells carry `num`, while the customer name stays a plain cell. The `USD` is illustrative, as pages show the business's own currency code.